**An outcome evaluation in my Managed Agents session started a while ago with no verdict yet. How do I know it isn't stuck?**

Watch for the heartbeat. While an outcome evaluation cycle is in progress, the beta Claude Managed Agents session stream periodically emits `BetaManagedAgentsSpanOutcomeEvaluationOngoingEvent`.

These heartbeats arrive between `span.outcome_evaluation_start`, which marks the beginning of the cycle, and the corresponding `span.outcome_evaluation_end`, which carries the verdict. Their purpose is to separate an evaluation that is actively running from one that is stuck. As long as heartbeats keep arriving, the evaluation is still at work, even though no verdict has been delivered.